**Is there a reusable way to make a general Claude agent act like a specialist in one field, say contract drafting?**

Agent Skills are built for that. A Skill is a reusable, filesystem-based resource that gives Claude domain-specific expertise in the form of workflows, context, and best practices. For contract drafting, you would write down the steps your drafters follow, the background they rely on, and the practices they consider correct, then store that material as files in a Skill. That expertise turns a general-purpose agent into a specialist. Because the Skill is reusable, you build it once, and Claude draws on it automatically whenever a request is relevant to it.